`ant beta:sessions create` and `ant beta:sessions connect` work as a pair for talking to a Claude Managed Agents agent from a shell. The first starts a session from an agent ID and an environment ID, and here its ID is stored in `SESSION_ID`. The second opens that session's chat view.

```bash
SESSION_ID=$(ant beta:sessions create --agent "$AGENT_ID" \
  --environment-id "$ENVIRONMENT_ID" --transform id --raw-output)
ant beta:sessions connect "$SESSION_ID"
```

Press Ctrl+C to leave the chat. The session keeps running afterward.